**Timeline: when each multiagent decision takes effect**

In Claude Managed Agents (beta, header `managed-agents-2026-04-01`), a `multiagent` block of type `multiagent_20261001` is resolved in stages. That type is not offered on Amazon Bedrock.

**When the agent is created.** Entries in `predefined_agents`, the lists of saved agents that may receive work, get their versions. `{"type": "agent", "id": agent.id, "version": agent.version}` fixes the version you name. `{"type": "agent", "id": agent.id}`, or just the string, such as `"agent_01J8XkN5uT3vHpLqRfWdY2"`, takes whichever version is latest right then. Validation happens too. `subagents` and `workflows` each have an `inline_agents` switch, on by default. Setting one to `{"type": "disabled"}` while its own list is empty, as lists are by default, yields a 400 error.

**When the agent is updated.** An update that sends a list resolves its unversioned entries to the latest versions again. The server applies the empty-list check to the settings that result from the update.

**When a session is created.** Agent configuration overrides supplied for the session reach the session's agent. They also reach its copies, which exist if `{"type": "self"}` is listed. Agents referenced by ID ignore them.

**When work is handed out.** Inline agents, which are never saved, are defined only now. The session's agent defines one as it delegates, and a dynamic workflow (a program running many agents in the background) defines its own and writes each a system prompt. New session threads appear at this stage, for delegation and for workflow runs alike. The session's agent goes on reporting in the primary thread, which is the session-level event stream.

**After a subagent reports.** Its thread persists. A follow-up message finds the subagent still holding everything from its earlier turns.